Where does an Azure Functions app get proof of its own identity? A developer building a parking-complaint classifier for a city council needs that proof, a Microsoft Entra token, to exchange for Claude API access through Workload Identity Federation.

On App Service, Functions and Container Apps, the platform puts a local token URL in `IDENTITY_ENDPOINT`. The VM metadata service, IMDS, is not reachable there. In Python:

```python
import os
import requests

response = requests.get(
    os.environ["IDENTITY_ENDPOINT"],
    headers={"X-IDENTITY-HEADER": os.environ["IDENTITY_HEADER"]},
    params={"api-version": "2019-08-01", "resource": "api://<APP_ID>"},
    timeout=5,
)
response.raise_for_status()
token = response.json()["access_token"]
```

`<APP_ID>` is the client ID of the app registration that represents the Claude API audience. If the function has more than one user-assigned identity, the request adds `client_id=<IDENTITY_CLIENT_ID>` to choose one. Wrapped in a function, this serves as the Anthropic SDK's `identity_token_provider`.